**The Capabilities page in the Claude Console**

The **Capabilities** page of the Claude Console, at https://platform.claude.com/settings/capabilities, holds several distinct settings. Web search, web fetch, and the MCP connector each have their own. They are separate from **Allow images and PDFs by URL**, the setting an organization admin uses to turn off `url` sources for images and PDFs on the Claude API, Claude Platform on AWS, and Claude Models on Google Cloud (Anthropic managed).